The `run` argument of `BetaRunnableTool` in the Claude API's PHP SDK is the closure that the beta tool runner invokes when Claude calls the tool. It can accept the tool input as an array keyed by parameter name and return a string. Structured data is encoded with `json_encode([...])`, and numbers are cast with `(string)`. Each snippet below is the `run` argument of a different tool.

```php
// weather tool
run: fn (array $input): string => json_encode([
    'temperature' => '20°C',
    'condition' => 'Sunny',
]),

// sum tool
run: fn (array $input): string => (string) ($input['a'] + $input['b']),
```